How an attachment reaches Claude makes no difference to which key protects it. Sending it inline with a request and uploading it ahead of time both lead to encryption with the organization's own key on Claude Platform. Messages get that protection as well, and so does at-rest data from the Skills API and Batch API, provided it wasn't written before the key took effect. The upload route is the Files API, and the coverage comes from customer-managed encryption keys (CMEK).